**First time adding Sign in with Claude. Can I create the account immediately and show my legal pages afterwards? And how long may I hold on to what I receive?**

The order is the other way round. Section 2 of Anthropic's Linked Identity Terms requires you to maintain a privacy policy that covers Sign-In Data, such as the user's name and email address. You present that policy and your own terms before you create an account for the user.

On retention, you must delete Sign-In Data within 30 days after the user's account with you closes or at the user's request. The exception is when law requires you to keep it. Sign in with Claude is a beta service.